**New to this. In Anthropic's prompting tutorial, is there somewhere to try things out myself, and how do I check my work?**

Yes on both counts. Every lesson in Anthropic's Prompt Engineering Interactive Tutorial (in the anthropics/courses GitHub repository) has an "Example Playground" area at the bottom. There you are free to experiment with that lesson's examples and see for yourself how a change to a prompt changes Claude's response. For checking answers, Anthropic provides an answer key as a Google spreadsheet, linked from the tutorial's README. Each of the 9 chapters also comes with a set of exercises alongside its lesson.